Diego builds a settings screen for a marketing agency's internal assistant. He wants one tab for skills the agency's staff wrote and another tab for skills made by Anthropic. His first draft downloads everything and sorts the items in the browser.

The Claude API can do that filtering itself. The beta List Skills endpoint, `GET /v1/skills`, has an optional `source` query parameter; when it is given, only skills from that origin are returned. Setting it to `"custom"` yields just user-created skills, and `"anthropic"` yields just Anthropic-created skills. Diego makes one request per tab:

```bash
curl "https://api.anthropic.com/v1/skills?source=custom" \
    -H 'anthropic-version: 2026-10-21' \
    -H "Authorization: Bearer $ANTHROPIC_API_KEY"

curl "https://api.anthropic.com/v1/skills?source=anthropic" \
    -H 'anthropic-version: 2026-10-21' \
    -H "Authorization: Bearer $ANTHROPIC_API_KEY"
```